Before launching the next round of test calls, a script may want to know how much room it has left under its rate limits. When that script talks to Claude through an official OpenAI SDK, using Anthropic's compatibility layer on the Claude API, the answer arrives in the response headers. Leftover request capacity is in `x-ratelimit-remaining-requests`, and leftover token capacity is in `x-ratelimit-remaining-tokens`. The layer gives both headers full support, unlike `x-ratelimit-limit-requests` and `x-ratelimit-limit-tokens`, which it does not return.